**Q: I heard the GitHub MCP server is basically repo search for public projects. Would it be any use for watching CI on our private repos?**

It does much more than search, and it works with both public and private repositories. The official GitHub MCP (Model Context Protocol) server gives a Claude Agent SDK agent over 100 tools across GitHub's ecosystem, including managing issues and pull requests, monitoring CI/CD workflows and analyzing code security alerts.

That makes CI monitoring a good fit: the Claude Cookbook's Python observability agent uses this server to analyze a repository's CI health. Two prerequisites apply in that example: a GitHub Personal Access Token and a running Docker. The easiest demo token, a fine-grained one with default options, covers public repos.